**My config checker fails any Claude workspace rate limit entry that lacks one of the three per-minute limiters. It's flagging a lot. Is the data incomplete?**

The checker's rule is too strict. Overrides in the Rate Limits API are stored per limiter type, so the default response of `/v1/organizations/workspaces/{workspace_id}/rate_limits` can show a group with only some limiters in `limits[]`. An example entry for the group labeled "Claude Opus 4.x" has two:

```json
[
  { "type": "requests_per_minute", "value": 1000, "org_limit": 4000, "source": { "type": "workspace" } },
  { "type": "input_tokens_per_minute", "value": 500000, "org_limit": 10000000, "source": { "type": "workspace" } }
]
```

`output_tokens_per_minute` is absent because the workspace doesn't override it, and the organization's value applies (800000 in the matching example organization entry). Have the checker treat an omitted limiter type as inherited.